# How much of a tool call a local session transcript returns

Transcripts of sessions that run on users' machines come from the Compliance API endpoint `GET /v1/compliance/apps/sessions/local/{session_id}/messages`. It is available only to Claude Enterprise organizations, and coverage of some products is in beta. Two things decide how much tool activity you see in a response: the block shapes and the byte caps.

**Shapes.** A message's `content` array holds only three block types.

| Block | Fields |
| --- | --- |
| `text` | `text`, `truncated` |
| `tool_use` | `id`, `name`, `input`, `truncated` |
| `tool_result` | `tool_use_id`, `name`, `is_error`, `content` (an array of `text` entries), `truncated` |

MCP tool calls and results, and most server tool calls and results, are normalized into the two tool shapes. Every other block type is replaced by a `[<block type> content not shown]` placeholder.

**Caps.** The query parameter `tool_use_input_max_bytes` limits tool call inputs, and `tool_result_max_bytes` limits tool results. Each defaults to 10,000 bytes. Passing `-1` selects the server maximum, roughly 1 MiB for each string. A number above that maximum is clamped down to it, while `0` fails with 400 Bad Request.

**What a cut looks like.** The string stops on a character boundary, a notice such as `…[truncated; pass tool_result_max_bytes=-1 for the server max]` is appended to it, and the block reports `"truncated": true`. Because `input` is a JSON-encoded string and not an object, a shortened `input` is no longer valid JSON. Decode it only when the block is untruncated, or raise the cap and fetch again.

Blocks of type `text` follow a separate rule. They always stop at about 1 MiB, no parameter changes that limit, and a block at the bound also has `"truncated": true`.